The Aptus.AI - NextOS plugin in the Claude marketplace is read-only. It makes no changes to the user's account, and it never returns the full text of a legal source; its reports instead carry short verbatim quotations and a link to the full text on the Aptus.AI platform. Using the plugin requires an Aptus.AI account with an active subscription.